**Q: In the bio-research plugin's scientific-problem-selection workflow, is the literature search a one-time job at the ideation stage?**

No. Skill 9, the meta-framework that guides a researcher through Skills 1-8 in Anthropic's knowledge-work-plugins repository, directs PubMed searches at six points:

- Skill 1 (Ideation): assess generality, find precedents, gauge competition.
- Skill 2 (Risk): technical feasibility, biological evidence and benchmarks.
- Skill 3 (Impact): field exemplars, evaluation frameworks and benchmarks.
- Skill 4 (Parameters): successful parameter choices and cautionary tales.
- Skill 6 (Adversity): productive pivots and upgrade examples.
- Skill 8 (Integration): communication models and comprehensive references.

Skills 5 and 7 are not on that list. The decision tree phase (Skill 5) has no major search unless a decision point needs technical information.